A spreadsheet add-in uses Claude Sonnet 5.6 to write formulas. A few complicated requests come back wrong, and the developer's instinct is to jump straight to the most intensive setting for all traffic.

The effort parameter, which sets how many tokens Claude spends, offers steps in between. Claude Sonnet 5.6 supports `low`, `medium`, `high`, `xhigh` and `max`. The place to start is the default, `medium`, written explicitly: in the Python SDK, a Messages API call with `model="claude-sonnet-5-6"` and `output_config={"effort": "medium"}`. Other levels should then be tested on the add-in's own requests.

When `medium` falls short, `high` and `xhigh` come next. `max` is last, because on Claude Sonnet 5.6 it can consume many more tokens without improving anything. In the other direction, `low` cuts token use, but the model checks its work less, which is worth weighing for formulas that must be correct.